**Q: To change an answer I gave the privacy-legal plugin, I have to sit through the whole interview again, don't I?**

No. In Anthropic's claude-for-legal privacy-legal plugin, your answers live in the practice profile, a plain text file at `~/.claude/plugins/config/claude-for-legal/privacy-legal/CLAUDE.md` that you can edit directly. The interview command also takes options:

```
/privacy-legal:cold-start-interview --redo
/privacy-legal:cold-start-interview --redo <section>
/privacy-legal:cold-start-interview --check-integrations
```

The first runs a full re-interview, the second re-interviews one part, and the third re-checks what is connected. You can also ask in plain words, such as "update my playbook to prefer X" or "change my escalation threshold to Y", and the relevant skill will write the change.